**Checking whether an agent keeps working during tool calls**

In Claude Managed Agents, a deployment determines whether its agent may continue working and answer messages while tool calls are still running, and every session created from that deployment follows the setting. Terraform users can read it through the Anthropic provider's `anthropic_beta_deployments` data source, where each item has an `async_tools` attribute with nested `disabled` and `enabled` variants.

```hcl
data "anthropic_beta_deployments" "all" {}

output "async_by_deployment" {
  value = { for d in data.anthropic_beta_deployments.all.items : d.id => d.async_tools }
}
```